A property-management firm's token service sits at a public address on a different host from its login page, and the developer hopes to paste that address in directly rather than use the MCP tunnel hostname. The connector in question serves a tenant-requests MCP server to Claude Enterprise.

**Tunnel OAuth configuration**, the connector setting that holds OAuth URLs, does allow a public `https://` URL in its token and registration fields, provided Claude can reach it. The URL must share its origin, meaning scheme, host, and port, with the **Authorization endpoint**. Anything else is outside what the fields accept: only that origin or a URL under `tunnel.anthropic.com` qualifies, since Claude sends the token exchange and the client credentials there. A different host fails the origin test, so the firm uses the authorization server's route instead, as in `https://auth.abc123.tunnel.anthropic.com/oauth/token`.